**Questions and answers: preparing for "Tool use with the Messages API"**

*How long is this Claude Academy course, and how is the badge earned?*
It lists 9 lessons and 1.5 hours, and eight of the lessons are main lessons. The completion badge goes to learners who pass the single graded quiz.

*I have never written a tool loop myself. Can I begin here?*
Take Claude Platform 101 first. That is the prerequisite for anyone who has not written the loop by hand at least once, where the loop means that Claude calls your tool, your code runs it, and the result goes back to Claude.

*Will I have to write code during the lessons?*
No code is written on the page. Examples use the Python SDK, with JSON in some lessons, and reading both is sufficient. You apply the fixes to your own tools afterwards.

*What do I need in order to try a technique on my own?*
You need an API key from a Claude Console account.

*How do my files reach Claude when I try the code execution tool?*
You upload them with the Files API. The code execution tool, which Anthropic provides, then lets Claude run Python on those uploaded files.

*Is an API key enough for computer use?*
It is not. Computer use lets Claude operate a desktop app through your program, so trying it also takes a desktop running in a container and code of your own to drive it.